**No Audio Data in Zoom RTMS**

No Audio Data is an entry in the Zoom Plugin for Claude's RTMS troubleshooting guide. It attributes missing audio in Zoom RTMS to three causes: a wrong `media_type` bitmask in the handshake, no participants speaking, or audio not being enabled in the meeting. The fixes follow the same order: verify that `media_type` includes AUDIO (1), wait for a participant to speak, and check the meeting's audio settings.

```javascript
media_type: 1  // Just audio
media_type: 9  // Audio + Transcript
media_type: 32 // All media
```